"We can't spend another cent on this feature," says the founder of a small astronomy app whose nightly sky guides, written through the Claude API, take too long to finish. The developer had assumed that fast mode, the paid `speed` setting, was the only way to get output sooner.

Two other changes move the same part of the wait and add no cost, because both reduce the number of output tokens, which the model writes one at a time. The first is specifying an output shape, ideally with an example, such as a short list of visible objects. The second is a lower effort level; effort sets how many tokens the model spends on thinking, text and tool calls. A shape can cut needed content and lower effort trades some capability, so both need checking on the eval, the app's quality test set, just as much as fast mode does.